**Giving Claude a search tool**

A search tool is an alternative to having an app search its documents before calling the Claude API. The app gives Claude a tool that searches those documents, such as a store's help center. The work is then divided: Claude decides when to search and writes the search terms, and the app runs each search. This helps with questions like "My blender broke. Can I return it, or is it covered by the warranty?", which need articles on two topics that a single search in advance might not find.